The `entry` array is the part of a FHIR search Bundle (the resource returned for a search) that lists the results. In the structure shown by the `fhir-developer` skill of Anthropic's Claude for Healthcare plugin, each item has three members: a `fullUrl`, the `resource` itself, and `"search": {"mode": "match"}`. A Patient with the id `123` appears like this:

```json
"entry": [
  {
    "fullUrl": "https://fhir.example.org/Patient/123",
    "resource": { "resourceType": "Patient", "id": "123" },
    "search": { "mode": "match" }
  }
]
```